Small files arrive instantly in Amara's lab-inventory agent, while large datasets take several browser actions to finish. Her executor currently emits both a "began" and a "finished" record for the tiny ones in a single reply to Claude.

The Claude Messages API allows at most one state change per `download_id` in a result. These changes go in the `state_changes` array of a `browser_state` block, inside the `tool_result` for a browser toolset member call. For a slow dataset, Amara reports `download_started` in the result of the call that began it. A later result then reports `download_completed` with the same `download_id`. For a tiny file that finished during the call that started it, she sends `download_completed` alone, with no prior `download_started`:

```json
"state_changes": [
  {
    "type": "download_completed",
    "download_id": "dl-7",
    "url": "https://example.com/reagents.csv"
  }
]
```